**Q: Front-end dev here. Unit tests don't tell me whether a page looks like the design. How can Claude check visual work, and how many tries should I expect?**

Claude needs a way to see the result, which Anthropic's AI-native SDLC playbook (August 21, 2026) calls crucial for UI work. That means either a browser tool or a screenshot utility wired in via MCP. Provide the mock of the intended design as well, then let Claude iterate through four steps: implement, screenshot, compare and adjust. The playbook describes two or three rounds as normal and says the result should improve with each one. A target such as "the screenshot matches the attached mock" lets Claude judge the work without asking you.